**Q: Testing a mod from a script with `claude -p` and `--plugin-dir`. Which stream carries mod errors?**

Stderr, for the most part. In a `claude -p` run with `--plugin-dir`, using the default text output format, Claude Code sends the line that names your mod and describes the problem to stderr. If your script only captures standard output, that line won't be in what you saved.

One case goes elsewhere. When another mod refuses yours, Claude Code records that refusal in the debug log, not on stderr. An empty stderr therefore doesn't rule out a refusal by another mod, so check the debug log as well when the mod still appears to do nothing.